Classifier refusals on Amazon Bedrock have the status Available in the Messages API and cover eight models: Claude Fable 5.1, Claude Mythos 5.1, Claude Fable 5, Claude Mythos 5, Claude Opus 5.5, Claude Opus 5, Claude Sonnet 5.5 and Claude Haiku 5.5. A classifier refusal is the response that comes back when a safety classifier, a check that runs on requests and responses, declines a request. It carries no answer or only part of one. Amazon Bedrock (bedrock-runtime) is a separate platform entry with a different set of models.